After an update, a game developer notices that the rows Claude Code shows for its subagents have lost the custom appearance she configured. Her settings file is unchanged and no loading problem appears, so she suspects a typo or a bug.

Neither is the cause. Claude Code 2.1.323 removed the `subagentStatusLine` setting, and subagent rows now always use the default look. Editing the value of that key will not bring her styling back, because the setting no longer exists.

The leftover key does not break her configuration. According to the 2.1.323 changelog, settings files that still hold `subagentStatusLine` load as before. She can leave the file as it stands, and her subagent rows will appear in the default look either way.